**`scan_pending` vs `scan_failed` in the Claude Enterprise Plugins API: retry both?**

No. Only `scan_pending` calls for a retry. Both codes arrive in `error.details.error_code` and concern the content scan of a plugin version, but they describe different states.

`scan_pending` has status 409 and means that the version's `content_scan` still reads `processing`. Wait until the scan has finished, then send the request again.

`scan_failed` has status 400 and means that the scan blocks that version, so members cannot be served it. The blocking result is already in, and one way forward is to choose a different version of the plugin. Branch on the code in your client so that the two cases get separate handling.